The **Connect storage** dialog in the Claude Console is used when connecting a customer-owned bucket for Enterprise Frontier Safeguards (EFS), which is in beta, on Claude Platform on AWS. Its **AWS account ID** field arrives already filled with the ID of the AWS account where you signed up. That value is editable, and changing it lets you create the bucket in another AWS account. The bucket becomes usable by workspaces after **Test setup** passes.